**Q: For a custom tool on a Managed Agents agent, who decides whether a call is permitted, and how does my client find out?**

The server decides, and it does so for each call. When you define a custom tool under `tools.custom` in the Anthropic Terraform provider's `anthropic_beta_agent` resource, the server evaluates `tools.custom.permission_policy` every time the agent calls that tool.

Your client reads the result from the call's `agent.custom_tool_use` event, where the decision appears in `evaluated_permission`. The decision can be allow, ask or deny, and each one leads to different client behavior: run the tool, answer with a confirmation first, or leave the tool unrun. Since the policy is evaluated per call, check `evaluated_permission` on every `agent.custom_tool_use` event.